`list_cost` and `active_seconds` exist at two levels in Claude Managed Agents (beta): in the session's `usage` object, and in the `usage` object of each session thread. The Java and PHP SDKs spell them `listCost` and `activeSeconds`, while C# and Go use `ListCost` and `ActiveSeconds` inside `Usage`. The thread-level numbers are each rounded on their own, and they leave out the cost of the session's running time. Added together, they therefore don't exactly equal the session's `list_cost`. Treat the session-level value as authoritative.